Short prompts go in and long bedtime stories come out of a children's storytelling app on the Claude API. Its company holds reserved, prioritized capacity, yet on busy evenings many requests get ordinary handling while most of the input allowance sits unused.

The reserved capacity is a Priority Tier commitment, which has two numbers: input tokens per minute and output tokens per minute. Anthropic assigns a request to Priority Tier when the organization has sufficient Priority Tier capacity in input tokens per minute and in output tokens per minute. Otherwise, the request proceeds at standard tier, the best-effort default. Long stories can use up the output side while input capacity remains, so the output number is the one to check. The response's `usage.service_tier` field shows the tier each request received.

Service tiers are legacy, and commitments are no longer sold; existing ones run through their contract end date.